**Question:** New to Claude Code here. My organization doesn't allow API keys, but we have Anthropic Console accounts. Can I still log in?

**Answer:** Yes. Claude Code 2.1.243 added a keyless sign-in designed for organizations that don't allow API keys. Run `/login`, choose Anthropic Console, and pick "Sign in with your Console account". That option is marked as recommended.

The new choice was added alongside creating an API key, so the API key route remains available under the same `/login` → Anthropic Console path for organizations that permit keys.